**Does `succeeded` guarantee my schema in a batch?**

*I use structured outputs in my Claude Message Batches, so the model's reply is supposed to follow a schema I supply. If a result says `succeeded`, I can load it without checking anything else, right?*

Not quite. With structured outputs in the Message Batches API, a `succeeded` result can in rare cases fail to match your schema. Read the stop reason before you use the result. It is the `stop_reason` field on the message inside the result, where a value such as `end_turn` appears.

The model version matters here. On models later than Claude 5.5, a stop reason can tell you when the output doesn't match the schema. Put the stop reason check between confirming that the result type is `succeeded` and passing the content to downstream code.